# Claude Fable 5.2 and Claude Mythos 5.2: an overview

On November 9, 2026, Anthropic launched two models for demanding reasoning and long-horizon agentic work: Claude Fable 5.2, with the model ID `claude-fable-5-2`, and Claude Mythos 5.2, with the model ID `claude-mythos-5-2`. They share one price: $8 USD per million tokens (MTok) of input and $40 USD per MTok of output.

Access differs between them. Only organizations verified through one of Anthropic's verification programs, such as the Cyber Verification Program, can use Claude Mythos 5.2. Claude Fable 5.2 is offered on these platforms:

- the Claude API
- Amazon Bedrock (`bedrock-runtime`)
- Claude Platform on AWS
- Claude Models on Google Cloud (Anthropic managed)
- Claude Models on Google Cloud (Google managed)
- Claude in Microsoft Foundry

Both models come with a data condition. They require 30-day data retention, and an organization under zero data retention cannot use them unless Anthropic expressly authorizes it.

Two features arrived on the same day. Fast mode launched for both models, producing output up to 2.5x faster at premium pricing. It works in Messages API requests on the Claude API, on both the Anthropic managed and Google managed versions of Claude Models on Google Cloud, and on Microsoft Foundry, where it is a separate deployment. That list is shorter than the list of platforms that serve Claude Fable 5.2, so fast mode availability needs its own check. Dreams, a feature in research preview, also added Claude Fable 5.2 to its supported models.